**Q: How can I verify Bedrock is actually checking Claude's actions in auto mode? I connect straight to AWS.**

By default, Claude Code in auto mode has Amazon Bedrock check each of Claude's actions before it runs. For a direct connection like yours, this test confirms it for the main conversation and needs Claude Code v2.1.319 or later:

1. In auto mode, on a supported model, send a prompt.
2. Wait until the reply arrives.
3. Run `/status`.
4. Find the **Auto mode server** row and look for `Enabled`.

These steps apply only to direct connections. Anyone reaching Amazon Bedrock through a gateway or proxy should follow the separate procedure for debugging auto mode checks instead.